Identity federation was never set up at the community theatre where a volunteer maintains the seating-plan MCP (Model Context Protocol) server. She is comfortable with `openssl` and wants Claude to reach that private server anyway.

Manual credential provisioning for MCP tunnels on Claude Platform (research preview, access by request) fits, because no setup component, the binary that otherwise provisions credentials, runs in this mode. She does four things herself:

1. Copy the tunnel token from the Claude Console.
2. Generate a CA (certificate authority) and a server certificate, for example with `openssl`.
3. Register the CA in the Console.
4. Supply the token and certificate as secrets to the tunnel stack, meaning the proxy and cloudflared containers.

The Helm chart calls this External mode. She must set `setup.enabled: false`, since the default is `true`. In the deploy guides the matching tab is "Without programmatic access".